**Q: Where did the `Glob` and `Grep` tools go? My Mac doesn't use them in Claude Code anymore, though my coworker's Windows machine seems the same as ever.**

Both observations fit a change in Claude Code 2.1.117. On native builds for macOS and Linux, that release replaced the `Glob` and `Grep` tools with embedded `bfs` and `ugrep`, which are available through the Bash tool. Anthropic's stated benefit was faster searches without a separate tool round-trip. The change depended on both the platform and the type of install. Windows builds were unchanged, which explains your coworker's machine, and npm-installed builds were unchanged as well. Only a native macOS or Linux build got the embedded `bfs` and `ugrep`.